Rosa manages a small wedding-photography studio and spends part of every week on the phone, arranging appointments with venues and reserving tables for client meetings. She would like to describe what she needs in a chat and have the call made for her.

PlaceCall, a plugin listed in the Claude marketplace on claude.com, covers this kind of errand. It makes phone calls to US businesses with an AI caller, and its listing names booking a table, an appointment or a restaurant reservation, or asking a question, as examples. Rosa stays in control of each call because she confirms it first. After the call, she gets back what the business said, so she learns the answer without having been on the line.